**`group_by[]` with several dimensions**

`group_by[]` is the array parameter that breaks down the Admin API's `usage_report/messages` report, and it accepts more than one dimension in a single request. With `["model", "service_tier", "workspace_id"]`, each result carries `model`, `service_tier` and `workspace_id` fields describing the row. Requests to this Anthropic endpoint use an Admin API key (`sk-ant-admin...`). In the Python fragment below, `params` holds the query parameters and `response` is the parsed JSON reply:

```python
params["group_by[]"] = ["model", "service_tier", "workspace_id"]

for bucket in response.get("data", []):
    for result in bucket["results"]:
        print(result.get("model", ""),
              result.get("service_tier", ""),
              result.get("workspace_id", ""))
```